A site reliability engineer asks Claude Code to keep an eye on a deployment log and speak up when an error line appears. The time runs out with nothing reported. He can't tell whether the deployment was quiet or the watching command itself had a problem, perhaps from a mistyped log path.

Monitor is the Claude Code feature behind this: a watch runs a command and can expire with no events. Claude Code 2.1.326 (November 16, 2026) improved that case. When a watch expires with no events and its command wrote to stderr, the standard error stream, Claude is told so and is told which file holds the output.

Both conditions must hold: the watch expired with no events, and the command wrote to stderr. When they do, the engineer can ask Claude which file holds the output and read what the command printed.